Turning separate section files into a finished protocol takes five stages in Anthropic's clinical-trial-protocol skill. Claude first confirms that the prerequisites are met, then joins the section files, then reads the combined protocol to verify it. The metadata files are updated next, and a completion summary is displayed last. This sequence is the execution flow of Step 5, "Concatenate Final Protocol", in the healthcare plugin of the anthropics/healthcare GitHub repository.